`zoom/videosdk-nextjs-quickstart` is the official GitHub quickstart repository for using the Zoom Video SDK with Next.js. The Framework Integrations reference in the Zoom plugin, a partner-built Claude plugin in Anthropic's knowledge-work-plugins repository, links to it for projects on the Next.js App Router. For projects on the Pages Router, the reference links to a branch of that same repository named `pages-router`, at `https://github.com/zoom/videosdk-nextjs-quickstart/tree/pages-router`.